Subscribers to an automated science newsletter received an issue whose lead story ended mid-paragraph. The pipeline takes the text that Claude returns from the Messages API and passes it straight to the mailer whenever the call succeeds.

The missing step is a check of `stop_reason` before the content is read. A refusal, the response that the Claude API returns when a safety classifier declines a request, can come partway through the output. It still has HTTP status 200, so the fragment looks like a finished story.

The order of operations should be:

1. Read `stop_reason` first.
2. If it is `refusal`, discard any partial output.
3. Show the `explanation` from `stop_details`, or a message of the app's own, here to the editor on duty. The explanation can be `null`, so a default message is needed.
4. Otherwise, read the content and send the story.